**Q: I launched the srt Windows install from my own account, but an admin typed their password at the elevation prompt. The profile read access is still for my profile, right?**

Right. In Anthropic Sandbox Runtime (srt) on Windows (alpha), read access to a profile's tool directories is a grant kept on disk. `windows-install` (`installWindowsSandbox()` or `installWindowsSandboxAsync()`) applies it right after the elevated step, without elevation. It is made by, and for, the user whose process called the install, even when another administrator account answered the prompt. The install's result shows the outcome:

```typescript
const r = await installWindowsSandboxAsync({ srtWin })
// r.profileGrant: { applied: true, userSid, result } | { applied: false, reason }
```